Residents ask a town-planning helper whether they can build a shed or raise a fence. Every question goes to the Claude API along with the town's full zoning code, and users stare at an empty box before any text shows up. The developer wants that initial pause shorter.

The pause is time to first token (TTFT), and it is the measure that prompt caching acts on. Each uncached input token adds to TTFT. A call that reads from the cache skips reprocessing the prefix, so TTFT falls on every call that gets a cache read.

How much it falls depends on how much of the prompt is cached. Here the unchanging zoning code dwarfs the resident's question, so the gain can be large. The code belongs first, with the question after it. Actual seconds vary with model, workload, traffic and network, so the developer should measure them.